Halfway through a long piece of work in Slack, a brewery's operations manager notices a mistake in the guidance that Claude was given. A developer corrects it through the API, the request succeeds, and yet the work already in progress still follows the old wording.

That's the expected behavior of the Claude Tag API (beta, Claude Enterprise organizations only). The guidance is the `instructions` field of a Bundle, changed through Update Bundle. Running sessions keep the instructions that they started with, so an update doesn't reach a session that was already under way when the change was made.

Resending the update won't alter that session. When the developer checks whether the correction took effect, a session that began before the update is the wrong place to look, because it still holds the earlier text.